**Three rounds into `/claude-api hillclimb`, the cases we studied are nearly all passing. Can I quote that score to my team?**

Quote the score from cases the analyzer never read. In this loop, which improves a Claude-powered app against a fixed eval, the analyzer is the step that reads transcripts and proposes changes. It will by design fix the specific cases it sees, so their score overstates the gain. Split the prompt set, choosing the lightest structure your case count allows that still gives a held-out number you trust. The default is train (transcripts read each round) and test (scored each round, never opened). A small set isn't split, and its scores are labelled directional.